A Slack channel with no guests that isn't shared is the right home for any Claude Tag routine that calls a gateway, cloud role, or authorization server through Federated agent access. The connection's bundle should be attached directly to that channel. The reason is a possible refusal: in Slack Connect, or where a guest is present and the guest setting is **Channel only**, direct attachment doesn't prevent a routine from being denied its identity token.